The `memo` skill in Anthropic's legal-clinic plugin (repository anthropics/claude-for-legal) rests on one stated principle: "The analysis is the student's." It describes the case analysis memo as the place "where the student's thinking lives," and it limits its own role accordingly with the words "This skill structures; it doesn't conclude." The last step of its instructions has Claude deliver the output with a prominent "the analysis is yours" label.